**Decision guide: cost, usage and return for Claude in Microsoft Foundry**

Anthropic says that Claude use in Microsoft Foundry is shifting from pilot projects to production across whole organizations, and that leaders are asking who uses Claude, what it costs, and how it pays off. Anthropic's page for the webinar "Claude in Microsoft Foundry: control the cost, prove the value" names topics that bear on each concern.

**If the concern is the cost of a workload,** look at four levers that Anthropic lists for any Claude workload in Foundry:

1. Choose the right model.
2. Set effort.
3. Cache prompts.
4. Trim instructions.

**If the concern is who is using developer tools and how much they can spend,** look at the Claude apps Gateway. For tools such as Claude Code running on Foundry, it adds per-user identity, dollar caps, and team attribution. It operates alongside the Azure controls that an organization already has.

**If the concern is whether the spending pays off,** measure return on investment (ROI) by tying spend to outcomes, and choose the outcome by type of use. Where Claude serves an API workload, Anthropic's example is cost per completed task. Where Claude serves a developer team, its examples are commits and pull requests.